**Indexing for Anthropic's search results**

To make search responses more relevant and accurate for users, Anthropic runs a robot that moves through the web and analyzes online content. A site owner who blocks that robot stops Anthropic's system from indexing the site for search optimization, and the site may then be less visible, and less accurately represented, in user search results. This robot is called Claude-SearchBot. It is separate from ClaudeBot, which collects potential training content, and from Claude-User, which handles user-initiated requests.